Someone on a theater's box office team asks why the Claude-powered ticket assistant still fumbles one question about group seating, and expects the tuning summary to show that whole conversation. The developer nearly pastes it in.

In eval hill-climbing on Claude Platform, where an app is revised round by round against a fixed eval, per-case detail has its own home: `report.html`. That file is generated by one of two builders. The full viewer offers transcripts, and the lite version offers trace files. The short text report written at the end, whether in a PR description or a markdown file, points to `report.html` for that material instead of duplicating it inline. The developer therefore sends the colleague to the group seating case in `report.html` and keeps the text report brief.